# Briefing: Reading Dreams Back from the API

**Subject.** The beta Dreams feature of the Claude API, in which a dream is an asynchronous job that produces a reorganized version of a memory store from past sessions.

**Two read endpoints.** One request surveys the workspace and the other inspects a single dream:

```
GET /v1/dreams
GET /v1/dreams/{dream_id}
```

The first returns the workspace's dreams ordered from newest to oldest. The second takes a dream ID and serves to check three things: the dream's status, its output memory store, and its token usage.

**Where the result is.** A dream's `outputs` hold references. An entry of type `BetaDreamOutput` points to the memory store that contains the result, and `BetaDreamMemoryStoreOutput` is the type for that memory store as an entry in `outputs`.

**Which model ran it.** The model comes from the request that created the dream, and the dream relies on it for all of its work. Code that parses the response should expect an object here. The model is always given as a `BetaDreamModelConfig` object, including when the create request supplied nothing more than a model ID.

**What went wrong.** When a dream's `status` is `failed`, the detail of the failure is carried by `BetaDreamErrorObject`.